`reference/saved_reports.md` is a reference file belonging to the report-builder skill in Anthropic's small-business plugin, published in the GitHub repository anthropics/knowledge-work-plugins. Its job is to hold the definitions of reports that the business owner has already built. As shipped, the file contains no reports at all. Its Reports list carries only a placeholder line: "No saved reports yet. The first one gets appended here after its first run." Entries therefore accumulate only as the owner actually runs reports.